`stream.toReadableStream()` and `MessageStream.fromReadableStream()` are the two halves of stream relaying in the Claude TypeScript SDK. The server wraps the first in a `Response`. The browser passes the response body to the second, imported from `@anthropic-ai/sdk/lib/MessageStream`, and gets `.on("text")` and `finalMessage()` with no API key. No custom wire format is needed.

```typescript
// Server: stream comes from client.messages.stream({...})
return new Response(stream.toReadableStream());
```

```typescript
// Browser: res is the server's response
import { MessageStream } from "@anthropic-ai/sdk/lib/MessageStream";

const stream = MessageStream.fromReadableStream(res.body!);
stream.on("text", (text) => console.log(text));
const message = await stream.finalMessage();
```